For people in a third-party (3P) Claude Desktop deployment to see their individual model gateway limits, and to get a notice as they approach one, two conditions must hold. Sign-in has to go through an identity provider or a credential helper, and the gateway must respond to `GET /api/oauth/usage`. The limits then show under Settings > Usage, an addition made in v19.56994.1 on 2026-12-22.